**Why `/login` rejects a dual-stack internal ALB for Claude apps gateway**

Public-range AAAA records are rejected by the private-network check at `/login`. An internal Application Load Balancer (ALB) on AWS publishes such records when it is dual-stack, so that type does not suit Claude apps gateway, the private HTTPS endpoint that Claude Code developers sign in to. Create the ALB as IPv4 instead, as the worked ECS Fargate example does with `--scheme internal --type application --ip-address-type ipv4`. Here `$PRIVATE_SUBNETS` and `$ALB_SG` stand for your private subnets and the load balancer's security group:

```bash
ALB_ARN="$(aws elbv2 create-load-balancer --name claude-gateway \
  --scheme internal --type application --ip-address-type ipv4 \
  --subnets $PRIVATE_SUBNETS --security-groups "$ALB_SG" \
  --query 'LoadBalancers[0].LoadBalancerArn' --output text)"
```